**Q: I'm new to this and just finished the Agent SDK workshop. Where does the actual Python library live, and what should I read first if I want to make a real project?**

The Python Claude Agent SDK is on GitHub in the repository anthropics/claude-agent-sdk-python:

https://github.com/anthropics/claude-agent-sdk-python

Read its README and then browse its `examples/` directory. Those are the first starting point that Anthropic's Agent SDK workshop lists for anyone who wants to build something real afterwards. Two further suggestions follow them: the cookbook agents in the `claude_agent_sdk` directory of anthropics/claude-cookbooks, and the breakout agent that you built during the workshop, once you replace its mock tools with real integrations.